**How do I suggest a plugin when Claude hits a particular server?**

I was about to put `https://registry.terraform.io/` in our `marketplace.json`. Is the full URL right?

Drop everything but the hostname. The `hosts` signal in a Claude Code plugin's `relevance` block takes bare lowercase hostnames, with no scheme, port or path:

```json
"signals": { "hosts": ["registry.terraform.io"] }
```

Claude Code compares these entries with hostnames seen in `http://` or `https://` URLs in Bash commands during the session. The comparison is an exact match that ignores case. You can list up to 20 entries, each no longer than 128 characters.